A solar installer has to get a quote to a warehouse owner today, and nobody can confirm before then how the crew will reach the roof. Waiting would stall the job.

When the job needs to move, the proposal-builder skill in Anthropic's Small Business plugin tells Claude to assume, in writing. The assumption goes into the proposal itself, in the text the customer sees. The skill's sample wording names both the assumption and the added cost if it turns out wrong:

```
This quote assumes roof access by existing ladder. If a crane or lift is
required, add USD 1,800.
```

With a sentence of this shape in the installer's quote, priced for her own job, the proposal can go out today, and the warehouse owner knows in advance what changes the number and by how much.